**Taking over a Slack workspace that an owner connected to Claude Tag**

After an organization owner connects a Slack workspace, a platform team may want Terraform to control its Claude Tag settings. The risk sits in the first apply, which permanently clears every stored value absent from `settings` and can flip Claude on or off. Importing the workspace avoids that, and so does listing each value you intend to keep. For Claude Enterprise organizations on the beta Claude Tag API, the resource for an already set-up workspace is `anthropic_beta_claude_tag_slack_workspace`.